The `/process-doc` skill in Anthropic's Operations plugin, which documents a business process as a standard operating procedure (SOP), has a tip titled "Include the exceptions". It advises users to cover the exceptions when they document a process. According to the skill, "Usually we do X, but sometimes Y" is the most valuable part to document.